The bash tool in Anthropic's orchestration mode example for the Claude API, a session switch for default fan-out to parallel subagents, is the Anthropic-defined `bash_20250124` tool, and it is run locally. Among the constants at the top of the Python file are a bash timeout of 60 seconds and a tool result maximum of 8000 characters.

```python
BASH_TIMEOUT_SECONDS = 60
TOOL_RESULT_MAX_CHARS = 8000
```